**Q: How do the escalation questions in the employment-legal cold-start interview differ between an in-house team and a legal aid clinic?**

They follow separate branches in the cold-start-interview skill of the employment-legal plugin, part of Anthropic's claude-for-legal repository. In-house users, like those at midsize and large firms, are asked about their reporting line, who approves terminations above the severance threshold, and who signs off on RIFs (reductions in force).

Government, legal aid and clinic users are routed to what the skill calls the supervision model. Claude's questions there concern who reviews work product, what the sign-off chain looks like for client communications, and whether a supervising attorney of record is assigned per matter.